# Four prompting techniques for steadier Claude output

An application that sends the Claude API the same kind of request many times usually wants the same kind of answer back each time. Four prompting techniques make Claude's responses more consistent:

1. **Format specification:** the prompt states the exact shape of the output.
2. **Prefilling:** the developer writes the beginning of the `Assistant` turn. This is not supported on Claude 4.6 and later models or on Claude Mythos Preview.
3. **Examples:** the prompt shows a sample of the wanted output.
4. **Retrieval grounding:** answers are based on retrieved material.

Format specification depends on precision. The prompt defines the output as JSON, as XML or as a custom template, in enough detail that every formatting element the application requires is written down for Claude to follow.

For JSON, one pattern lists every key together with its type or its allowed values. A customer-feedback prompt does it in one sentence:

```text
Analyze this feedback and output in JSON format with keys: "sentiment" (positive/negative/neutral), "key_issues" (list), and "action_items" (list of dicts with "team" and "task").
```

Each parenthesis does a different job. The first limits `sentiment` to three values. The second makes `key_issues` a list. The third describes a nested structure, in which every entry of `action_items` carries a `team` and a `task`.

These techniques have a boundary. JSON that has to follow a schema belongs to structured outputs, the Claude Platform feature meant for that case, and a developer should use it in place of prompting on models that support it. The exception is an application that needs more flexibility than a schema allows, where describing the keys in the prompt remains the suitable approach.